Priya maintains a transit map that riders open inside Claude. Her server turns away iPhone requests because they don't name a referring page, and she is tempted to delete the check entirely.

A different header does the job. Her map is an MCP App (an interface that Claude renders for a tool call), and WebKit on iOS omits `Referer` on cross-origin subresource requests but does send `Origin`. Priya should allowlist on `Origin` instead of `Referer`. Requests from an MCP App in Claude carry an `Origin` under `claudemcpcontent.com`, so she allows origins matching `*.claudemcpcontent.com` and returns a corresponding `Access-Control-Allow-Origin` header.

Other connectors' MCP Apps match that pattern too and can read the responses. She must not return `Access-Control-Allow-Credentials`, and the pattern suits only public files, or an API that requires a token the app adds to each request and that returns `Cache-Control: no-store`.